**I put `configs` next to `name` and `model` at the top of my Claude Managed Agents agent body. Looking at it again, I'm unsure. Which fields belong at the top level?**

For a restricted agent, three are enough: `name`, `model` and `tools`. Both `default_config` (toolset-wide settings) and `configs` (per-tool settings) sit deeper, inside the `agent_toolset_20260401` entry of `tools`. Move yours there:

```json
{
  "name": "Restricted Agent",
  "model": "claude-opus-5-6",
  "tools": [
    {
      "type": "agent_toolset_20260401",
      "default_config": { "enabled": true, "permission_policy": { "type": "auto" } },
      "configs": [
        { "name": "bash", "enabled": false },
        { "name": "web_fetch", "enabled": false },
        { "name": "web_search", "enabled": false }
      ]
    }
  ]
}
```

That body, sent to `POST /v1/agents` under the `managed-agents-2026-04-01` beta, creates a `claude-opus-5-6` agent with the shell and web tools disabled.